Only one party holds the private key for the server certificate in an MCP tunnel on Claude Platform, a feature in research preview, and that party is you. As a result, the components in the middle of the path, the cloudflared connector and the tunnel edge servers, see ciphertext, even though Cloudflare operates the network beneath the Anthropic-provisioned, Anthropic-controlled tunnel. Requests are first readable within your network once they reach the routing proxy. The mechanism that keeps both requests and responses hidden from the transport provider is inner TLS.